The `quote-build` skill in Anthropic's Claude for Manufacturing plugin tells Claude what to do when a requested delivery date cannot be met: say so, and give the earliest date that can. The skill reasons that silently promising an impossible date is the failure this step exists to prevent, while a realistic alternative gives the estimator a commercial conversation they can actually have. In its sample wording, a requested 3 November "is not achievable" and "The earliest defensible date is 21 November, assuming material is ordered this week."